A public aquarium's exhibit-signage tool includes a homemade guard that blocks new work once it counts 25 AI workers in a session. The guard trips early, often when only a dozen sign writers exist.

It counts threads that Claude Managed Agents (beta) exempts. A session may have at most 25 child threads at a time, where each thread is one agent's place of work. Three kinds fall outside that limit:

- the primary thread, whose `parent_thread_id` is `null`;
- advisor consultation threads;
- the threads of a workflow run, the only ones whose `workflow_run_id` is not `null`.

Listing a session's threads returns the primary thread as well, so a raw count of the list overstates usage. The guard should skip these three kinds and count the remaining child threads, including idle ones, which hold their place until they are archived.